During long refactoring sessions, Lucía wants to see at a glance how much room Claude Code has left, as with a fuel gauge. The context window usage example for the status line, the scriptable bar at the bottom of Claude Code, does this. It prints the model name, a 10-character progress bar and the value of `context_window.used_percentage`.

Filled blocks (▓) number the percentage × 10 / 100, rounded down, and empty blocks (░) make up the rest. At 47%, Lucía sees four filled and six empty. The Bash version is:

```bash
#!/bin/bash
input=$(cat)
MODEL=$(echo "$input" | jq -r '.model.display_name')
PCT=$(echo "$input" | jq -r '.context_window.used_percentage // 0' | cut -d. -f1)

BAR_WIDTH=10
FILLED=$((PCT * BAR_WIDTH / 100))
EMPTY=$((BAR_WIDTH - FILLED))
BAR=""
[ "$FILLED" -gt 0 ] && printf -v FILL "%${FILLED}s" && BAR="${FILL// /▓}"
[ "$EMPTY" -gt 0 ] && printf -v PAD "%${EMPTY}s" && BAR="${BAR}${PAD// /░}"

echo "[$MODEL] $BAR $PCT%"
```